**Async tools: risky calls can come before approval**

Async tools on the Claude Messages API are built so that Claude keeps working while a call is marked `status: "running"`. During that time it can call the application's other tools, including a risky one such as a deploy, refund, or payment. Claude, for example `claude-opus-5-6`, can therefore call the risky tool before the approval or check for that step has passed. The application's own code has to enforce the approval or check for this reason.